**Before routing Transcripts, read the bucket's role names**

Whether a bucket in your cloud account is eligible for Transcripts and Safety Cases shows in how its roles are named. On Claude Platform, with Enterprise Frontier Safeguards (EFS) in beta, an ineligible bucket has to be replaced: set up a new one and select it for both **Safety Case and Transcript storage** and **Sealed Safety Data storage**. Fixed names like `anthropic-efs-ingest` mark the ineligible case, while an eligible bucket's role names begin with `anthropic-efs-<RoleDigest>-`.